**Q: What's the smallest thing I can vendor so that our Claude eval repo carries its own report tooling?**

Copy `shared/evals/report/build-report-lite.mjs` from the claude-api skill into your committed eval directory. This lite report builder is 15 KB and has no dependencies, and it makes an eval built with `/claude-api build-eval` fully self-contained. Without the copy, the builder stays with the skill, and a teammate must run a `/claude-api` command to extract it before regenerating `report.html`. The heavier alternative is the full report viewer, which consists of `build-report.mjs` and the `lib/` directory and comes to about 1 MB. You can copy that one only when those files are on disk.